Choosing a Claude model for document work does not involve checking whether it accepts PDFs, because all models do. There is also no enabling step, whether the application calls the Messages API or runs on Managed Agents. In both APIs, the feature that reads these files, called PDF support, is always on.